**Requests that succeeded but left no spans**

*We know some Claude API calls went through yesterday, yet our OpenTelemetry backend has nothing for them. I thought API tracing captured every request?*

It doesn't guarantee that, and two things can leave gaps. First, span delivery is best effort, so a span may not reach your platform. Second, the caller can opt a request out: turning off the sampled flag in its `traceparent` header leaves out that request's spans. Check whether the calling service sends the header with that flag off. Because of both behaviors, don't treat spans as a complete record of API usage. The Usage and Cost Analytics API also counts requests without spans, typically within 4 hours.